AI tool handoff, provided by the ai-tool-handoff skill in the M&A module of Anthropic's `corporate-legal` plugin, integrates with Luminance or Kira for bulk extraction plus a QA layer. Using it is optional. If the practice profile at `~/.claude/plugins/config/claude-for-legal/corporate-legal/CLAUDE.md` says no tool is used, all extraction runs through the direct skill instead.